A graduate student deploying a Python research agent has pasted his API key straight into a script, and he worries about committing it. He also wants his many trial requests to stay cheap, followed by a final run that matches the agent's original setup.

The Claude Cookbook notebook "Hosting your agent" (May 22, 2026), which hosts a Claude Agent SDK agent, handles both in one gitignored file, `hosting/.env`. He creates it from the template:

```bash
test -f hosting/.env || cp hosting/.env.example hosting/.env
```

Then he edits the file and sets `ANTHROPIC_API_KEY`. The hosting layer defaults to `claude-sonnet-4-6` so that test requests stay cheap, while the original research agent's default model is `claude-opus-4-6`. To match the original configuration exactly, he adds this line to the same file:

```bash
MODEL=claude-opus-4-6
```